How many of a team's reps use Common Room, out of how many? The manager-report skill in the partner-built Common Room plugin answers with two numbers. A rep who took any action or viewed any page counts as active, which is the `repsActive` metric. The number of reps the query covers is `repCount`. The skill lists the empty grouping `[]` for both, and of the two only `repCount` also accepts a breakdown by `team`.